A paused turn, reported by the Claude API as `stop_reason: "pause_turn"`, means that the server-side loop for server-executed tools (those Anthropic runs, such as `web_search`) reached its iteration cap while Claude was still iterating. It appears in place of `"end_turn"` and signals incomplete work. To continue, the application re-sends the conversation and includes the paused response in it. Claude then carries on from the point where it left off.